A designer heading into a design critique (crit) needs to know which teams to talk to and needs evidence, rather than taste, behind a proposal to reuse a pattern. Both can come out of one request to Claude in Claude Cowork. The stakeholder list results from asking which team owns each surface, and the evidence results from asking how each one performed. These two asks belong in the prompt for a pattern consistency audit.